A graduate student set aside his simulation code for seven weeks of fieldwork. When he came back, he resumed the old Claude Code session, saw the list of earlier checkpoints, picked one, and received `No files were restored`.

Claude Code's `/rewind` command restores code from backups kept for the session. A cleanup pass called the retention sweep deletes those backups, by default about 30 days after the session last saved one. The confusing part is that a session resumed after that point still lists its checkpoints in `/rewind`, yet rewinding to one of them can fail with this error.

His old backups are gone, so he has to restore the files from version control or ask Claude to reverse its edits. Because his projects often sit idle for months, he should raise the `cleanupPeriodDays` setting, which keeps backups longer in future sessions.